`server_tool_use` is the block type that records a server tool call in a Claude API response. Server tools are the ones Anthropic runs, such as web search and code execution. The block exposes the tool's name as `block.name` and its input as `block.input`. It appears in the response content together with a tool result block, which holds the output, and the regular `text` blocks. In the Anthropic Python SDK, with `response` returned by `client.messages.create`:

```python
for block in response.content:
    if block.type == "server_tool_use":
        print(f"Tool call: {block.name} — {block.input}")
    elif block.type == "text":
        print(block.text)
```